**Q: I inherited Python code that builds one long prompt string out of `HUMAN_PROMPT` and `AI_PROMPT`, with some instructions at the very top. How do I express that in `client.messages.create()` on `anthropic` 1.x?**

Split the Text Completions string by role. A single `f"{HUMAN_PROMPT} ...{AI_PROMPT}"` prompt turns into `messages=[{"role": "user", "content": "..."}]`. Instruction text placed ahead of the first `HUMAN_PROMPT` moves to `system=`. Where the two markers alternate, produce alternating `user` and `assistant` messages.

```python
# Text Completions prompt
prompt = f"Be brief.{HUMAN_PROMPT} Hi{AI_PROMPT} Hello.{HUMAN_PROMPT} Why is the sky blue?{AI_PROMPT}"

# Messages API
message = client.messages.create(
    model="claude-opus-5-6",
    max_tokens=256,
    system="Be brief.",
    messages=[
        {"role": "user", "content": "Hi"},
        {"role": "assistant", "content": "Hello."},
        {"role": "user", "content": "Why is the sky blue?"},
    ],
)
```